**Finding the old value of an edited IP allowlist range**

When someone edits an IP range on an organization's allowlist, the Claude Compliance API activity feed (GET `/v1/compliance/activities`) keeps the value that the range had beforehand. Look for an activity of type `org_ip_restriction_updated` and read `previous_ip_range`. Other updates are reported under the same activity type, such as turning the whole allowlist on or off or activating a range. If such an update left the range itself as it was, `previous_ip_range` does not appear, so code that reads the feed should treat it as optional.